**Q: Every time I click a different email, Claude for Outlook just quits halfway through what I asked. How do I stop that?**

Pin the Claude pane, and do it before you send your request. At the top of the Claude for Outlook pane there is a pin icon; select it, and the pane stays open as you move from one email to the next, which lets Claude keep working. An unpinned pane is at Outlook's mercy: when you select another email, Outlook can close it or reload it, and Claude stops at that point. Pin first, because pinning while Claude is already working can itself interrupt it.